`block_binding` is not a top-level parameter of the Claude Messages API. It is an object placed inside `thinking`, available under the beta header `thinking-binding-controls-2026-08-01`, and it sets how the API treats a replayed `thinking` block that fails the preserved-thinking check after a history edit. Its field must be spelled exactly `prefix_mismatch_behavior`, and it accepts `"error"` or `"drop_block"`:

```json
{"thinking": {"type": "adaptive", "block_binding": {"prefix_mismatch_behavior": "error"}}}
```